**Worked example: from first scan to emptied trash with Claude in Chrome**

Dana opens Google Drive and asks Claude in Chrome, the browser extension, to scan Downloads, Shared with me and the root level. Her prompt tells it to create folders by project, file type or year, to move files into them, and to flag anything uncertain or worth deleting. She adds that she wants to see the proposed folders and the uncertain files before any move takes place.

After she approves the structure, Claude sorts the files and reports what it organized, what it moved and what still needs her decision. That last list includes three versions of Budget_2023.xlsx, twelve old files to consider archiving, and three files that Claude could not categorize, among them Document (3).docx.

Dana reads the flagged list before requesting any removal, because Claude may not ask again for each file. Once she has confirmed which versions to keep, she writes:

```text
Go ahead and move the duplicate files you found to the trash. Keep the most recent version of each.
```

Claude can trash duplicates in bulk or one at a time. Dana asks only for the move to the trash and empties the trash herself later, which is the safer practice.

Two more follow-ups finish the job. The first asks Claude to move everything that has not been opened in over a year to an Archive folder, which clears her main view and deletes nothing. The second asks it to rename files with generic names, such as "Document (3)" or "Screenshot 2023-04-12", according to what they contain, so that they are easier to search for.